**scan-plugins and the calling job's token**

The `scan-plugins` action in anthropics/claude-plugins-community runs as a step inside the job that calls it, so it shares that job's `GITHUB_TOKEN`. For repositories that accept fully untrusted submissions, its README recommends stronger isolation: run the action in a separate job with empty permissions.

```yaml
    permissions: {}
```

The README adds that its example consuming workflow is already `contents: read` only.